**Origin and the Claude Compliance API**

Origin is endpoint observability for agentic AI. It shows every AI agent on an organization's fleet, what each one did, and where AI spend goes. The Claude Compliance API, Anthropic's API for monitoring Claude activity, adds Claude Enterprise usage from claude.ai and Claude Desktop. That usage is attributed to each user and folded into the same record as the agents Origin observes.